`anthropic-version` must accompany each Compliance API request, and its value must be an API version that is available, such as `2026-10-21`. This call to the Activity Feed sets it correctly:

```bash
curl --fail-with-body -sS \
  "https://api.anthropic.com/v1/compliance/activities?limit=1" \
  -H "x-api-key: $ANTHROPIC_COMPLIANCE_ACCESS_KEY" \
  -H "anthropic-version: 2026-10-21"
```

A value that is empty, or that does not match an available version, fails uniformly: every `/v1/compliance/*` endpoint responds with a 400 `invalid_request_error`.